**Q: We've had a Claude Enterprise project running for a while. If I tag it with a charge code today, the past spend gets rolled up under that code too, right?**

It doesn't. With project tags, the Claude Enterprise beta announced on November 6, 2026, for grouping project spend by charge code or client-matter number, earlier spend isn't tagged. A tag added partway through leaves out whatever the project spent before the tag was set. Work done outside a project isn't tagged either. For these reasons Anthropic advises setting tags before the work starts. In practice, that means an Owner creates the tag in Organization settings and someone who can edit the project sets its value first, and the work is then done inside that project.